Manuscript edits in an e-book publishing service can run for a long time, and the developer wants to know two things: which stretches are the model generating, and at what point the conversation history got condensed. So far he has guessed from gaps between chat messages.

Three events in Claude Managed Agents answer this directly. `span.model_request_start` marks that model inference started, and `span.model_request_end` marks that it completed, so each start and end bracket one model request. `agent.thread_context_compacted` signals that the conversation context was compacted.

All three can be watched live on `GET /v1/sessions/{id}/events/stream` or read afterwards from the paginated `GET /v1/sessions/{id}/events`. In the Python SDK those are `client.beta.sessions.events.stream()` and `client.beta.sessions.events.list()`. Persisted events carry `id`, `type` and an ISO 8601 `processed_at`, set when the event finishes processing, which lets him place them on a timeline.